The `files` field on a Compliance API chat lists attached files and long pasted text. It matters when a chat in the unified Claude experience continues in a remote session with `product_surface` `cowork_remote`. User messages in that remote session do not include those attachments or pasted text, and they usually do not indicate that such content exists. The remote session endpoints are available only to Claude Enterprise organizations.